Know-your-rights trainings, sample contracts and individual guidance, developed over decades, still could not always get to a domestic worker who was alone, unsure and facing a problem late at night. The risk for that worker is personal: "Every time you're asking for something, you are risking potentially losing your job." Those words, along with the description of the field as a "wild west" lacking clear work agreements and offering little job security, come from Ai-jen Poo, who co-founded the National Domestic Workers Alliance and serves as its president.